**`hold_key` (Claude beta browser toolset)**

`hold_key` is part of the browser toolset in the Claude beta Messages API. It holds a key or key chord down for a duration and then releases it. Key names are the same ones that the toolset's `key` action uses, such as "Return" or "Tab", and so is the "+" chord syntax that combines modifiers with a key, as in "ctrl+a". Its input type is `BetaBrowserHoldKeyInput`.